**Q: Am I right that in the anthropics/commerce-agents reference nothing in the tool layer charges anyone?**

Yes. The conversion table of `/review-commerce-agent`, a command in the commerce-builder Claude Code plugin, states the reference pattern as "One method per system, typed results; nothing charges". It replaces thin tools whose results are passed through as they arrive. The implementation lives in `backend.py` and `tools/registry.py` for each role, shopping or merchant, and the plugin's commerce-architecture skill covers the pattern. When the command maps an existing agent, its Tools row notes what each tool returns, whether that result is reshaped or passed through, and whether any tool places an order, charges or applies a change.